**Q: I've used `x-api-key` on every Claude API request I've written, so I figured it was mandatory for deleting a chat file through the Compliance API too. Is it?**

For this endpoint, `x-api-key` is marked optional. Anthropic's example request for Delete file in the Compliance API does not send it at all. It authenticates with an `Authorization` header carrying a bearer token, and it sends `anthropic-version: 2026-10-21`:

```bash
curl https://api.anthropic.com/v1/compliance/apps/chats/files/$CLAUDE_FILE_ID \
    -X DELETE \
    -H 'anthropic-version: 2026-10-21' \
    -H "Authorization: Bearer $ANTHROPIC_COMPLIANCE_API_KEY"
```

Here `$ANTHROPIC_COMPLIANCE_API_KEY` is the shell variable holding your key, and `$CLAUDE_FILE_ID` is the ID of the file. Don't use this call just to test credentials, because it permanently deletes the file and cannot be undone.